When something goes wrong in the middle of an upgrade, for instance while a Claude API integration is being moved from an older Claude model to Claude Haiku 5.5, the developer does not have to rely on documentation alone. Besides the migration guide, the API overview, the Models overview and the Claude Platform release notes, there is one more source of help for any migration issue: contacting support.